**Features eligible for zero data retention and HIPAA readiness: effort**

Among the Claude Platform features eligible for both zero data retention and HIPAA readiness is the control that trades response thoroughness against token efficiency. That control is the effort parameter, set in the Messages API as `output_config.effort`. Two limits accompany it: only select models support effort, and for zero data retention, restrictions apply to Covered Models.